A maintenance lead wants help working out why a press keeps going down, but the software holding her repair tickets isn't one that Claude can reach directly. She wonders whether her repair history is simply out of bounds.

In Anthropic's Claude for Manufacturing plugin, it isn't. Where a plant's CMMS (its maintenance system) has no live connector, the `onboarding` skill has a ready maintenance export specification to hand to IT. The specification describes a CSV file of maintenance work orders that lands in the plant's export folder on a schedule.

Three skills read that file in place of a CMMS connector: `breakdown-diagnosis`, `daily-production-report` and `data-consolidate`. Once IT schedules the export, her breakdown questions, the morning numbers and the plant's joined dataset can all draw on the maintenance records without any direct link to the system.